**I've done plenty of competitor research by hand. How thorough is the head-to-head that `/seo-audit` in Anthropic's marketing plugin runs against each rival site?**

The `/seo-audit` skill compares each competitor along seven lines. Keyword overlap covers terms both sites rank for and who ranks higher, while keyword gaps are terms the competitor ranks for and you do not. Domain authority signals estimate relative site strength from backlink profiles, referring domains and content depth. Content depth is also its own item: average content length, breadth of topic coverage and publishing frequency. Backlink profile observations note the types of sites linking to competitors and their link-worthy content. The last two are SERP (search results page) feature ownership and technical advantages, meaning site speed differences, mobile experience and structured data usage.